**`get_current_datetime` and `add_duration_to_datetime`: a two-tool example for Claude on Vertex AI**

`get_current_datetime` and `add_duration_to_datetime` are the two example tools that the Claude Academy course on Claude with Google Cloud's Vertex AI uses to illustrate multi-turn tool use. The user asks "What day is 103 days from today?" Claude replies with a tool use block, which is its request to run a function, naming `get_current_datetime`. The developer's server runs the function and returns the result. Claude next requests `add_duration_to_datetime`, and the server runs that one and returns its result as well. Only at that point does Claude have enough information for the final answer.